A freelance contractor has installed the audio software her client's Linux app depends on, and she now wonders where to tell Zoom's toolkit which sound system to use. She cannot find any settings file in her home directory.

The Zoom plugin's PulseAudio guide for the Zoom Video SDK for Linux (in anthropics/knowledge-work-plugins, under partner-built/zoom-plugin) has her create one. The file is `~/.config/zoomus.conf`. The guide first makes sure the directory exists with `mkdir -p ~/.config`, then writes a `[General]` section holding a single line, `system.audio.type=default`:

```bash
mkdir -p ~/.config
cat > ~/.config/zoomus.conf << 'CONFIG'
[General]
system.audio.type=default
CONFIG
```

This is the first configuration step in the guide, and it comes after PulseAudio is installed, because the SDK requires PulseAudio for its raw audio functions.